**When I replay a thinking block to the Claude API, which validation comes first, and does the order matter in practice?**

The model check comes first and the prefix check second. A `thinking` block's `signature` records the model that produced it along with the conversation record. The API first asks whether the current model can read blocks from that producer. Only then does it ask whether the conversation ahead of the block is unchanged.

The order has a practical effect. If a request goes to an older model that cannot read the block, for instance after a switch down from Claude Fable 5.1, the block is dropped as `model_binding_mismatch` and is never judged for history edits. That request therefore tells you nothing about whether the history ahead of the block was edited.